Up to $0.026 USD versus up to $1.26 USD or $1.02 USD: those are the costs Anthropic measured on the Messages API for changing a cached conversation of roughly 100,000 tokens, using Claude Fable 5.1, Claude Opus 5.5, and Claude Sonnet 5.5. The $1.26 figure is a system prompt edit, about 25 to 50 times its in-message equivalent. The $1.02 figure is a top-level effort change, 20 to 40 times its equivalent. The low figure covers both cache-preserving forms: a mid-conversation system message, and per-message effort, which is in beta.